**400 "organization disabled" in Claude Code**

The 400 "organization disabled" error, seen right after logging in to Claude Code, means that a stray `ANTHROPIC_API_KEY` environment variable is overriding the login. To fix it, unset the variable, remove it from your shell profile, and restart. Then check which authentication is in use by running this command inside Claude Code:

```
/status
```